# Watching a session versus steering it: an access model for Claude Platform on AWS

An operations console for sessions often has two kinds of user, those who observe and those who intervene. Claude Platform on AWS leaves that distinction to AWS IAM: each route maps to an `aws-external-anthropic` action, and managed policies bundle actions for common patterns. For an existing session, two actions carry most of the weight.

## Observers

`GetSession` is the whole view of one session. It authorizes the metadata, `GET /v1/sessions/{id}/events`, the stream at `GET /v1/sessions/{id}/events/stream`, the resources, and the threads with their own events and streams. Finding sessions through `GET /v1/sessions` takes `ListSessions`.

Both names fall under the `Get*` and `List*` wildcards, which the `VerbNoun` naming scheme keeps read-only. Read-only is still revealing: `Get*` brings conversation history, and also file bytes through `GetFile`, skill bytes through `GetSkill` and batch results through `GetBatchInference`.

Observers may already exist without anyone planning it. `GetSession` reaches holders of `AnthropicReadOnlyAccess`, `AnthropicInferenceAccess` and `AnthropicLimitedAccess` by way of `Get*`, and holders of `AnthropicSelfHostedEnvironmentAccess` by an explicit grant.

## Operators

`UpdateSession` is the action for intervening. It authorizes these routes:

```text
POST   /v1/sessions/{id}
POST   /v1/sessions/{id}/events
POST   /v1/sessions/{id}/resources
POST   /v1/sessions/{id}/resources/{id}
DELETE /v1/sessions/{id}/resources/{id}
POST   /v1/sessions/{id}/threads/{id}/archive
```

Because they share an action, someone permitted to send events is equally permitted to delete a resource or archive a thread. Demoting an operator by denying `aws-external-anthropic:Create*`, `Delete*` or `Archive*` leaves all six routes open, so the deny has to cover `UpdateSession`.